**Reader Testing, Stage 3 of doc-coauthoring**

Reader Testing is the third stage of Anthropic's doc-coauthoring skill, following Context Gathering and Refinement & Structure. Its goal is to verify that the document works for readers by testing it with a fresh Claude instance, called "Reader Claude", that has no context bleed from the conversation in which the document was written. The skill tells Claude to explain to the user that this testing catches blind spots, meaning things that make sense to the authors but might confuse others.